**In our extraction service, Claude delivers its answer by calling a tool, and we also log the reply's text. A reply always includes at least a little text, doesn't it?**

Don't count on that with Claude Opus 5.6. When the model gives its answer through a tool, your Messages API code has to cope with a response that contains no text at all. Go through the logging step, and anything else that reads the reply's text, and make sure each one works when there is none. This migration step applies to every starting model, including Claude Opus 5.5, older Opus models and Claude Sonnet 5 or later, and it matters only for integrations where the model answers through a tool.